**When does the local Claude Cowork VM start and stop? I'm trying to work out when our security sensor would be installed.**

The virtual machine (VM) that Claude Cowork uses on a user's computer starts the first time something needs it, which usually means the moment the user opens Cowork. It then keeps running until Claude quits or the user signs out.

That timing matters for the endpoint detection and response (EDR) integration, a beta for Team and Enterprise plans. Claude Desktop copies in the sensor package and checks its signature at each VM start, and it runs the vendor's install script at most once per start.